`cert_file`, `key_file`, and `secret_file` are file path settings of the `oauth_exchange` credential supplier, which gets short-lived model gateway tokens for a self-hosted Claude Managed Agents server. On Kubernetes, they point to paths under `/run/cma-server/extension-files/`. The files get there from a Secret that holds the certificate files and any client secret, and whose name you give in the chart value `server.extensionFiles.secretName`. For files named `client.pem` and `client.key`, the callback's `auth` line reads:

```yaml
auth: { type: mtls, cert_file: /run/cma-server/extension-files/client.pem, key_file: /run/cma-server/extension-files/client.key }
```